To see which Claude Code plugins came from your claude.ai account rather than from a marketplace install, look in `/plugin` during a session or run `claude plugin list` in your shell. If you don't want one of them, switching it off at your own scope is allowed unless your organization has made it required. In the shell listing, these plugins are identified by an ID of the form `<name>@synced`.